A developer who calls the beta project tag endpoints for a claude.ai project in the new projects experience will find a `chan_` ID in the response. That value is the project's ID, which is expected for this kind of project as opposed to a classic one. The response field that carries it is named `claude_project_id`.